# Worked example: two modern test configs in the MCP Inspector repository

A developer is moving an MCP server to the 2026-07-28 protocol revision, which the MCP Inspector calls the modern era. She has cloned the Inspector repository and built its composable test servers, and she wants reference behavior for cancellation and for resource updates over Streamable HTTP.

She begins with cancellation, starting a server from the repository root:

```bash
node test-servers/build/server-composable.js --config test-servers/configs/cancellation-modern-http.json
```

With the server's protocol era set to `modern`, she connects, runs `slow_task`, waits a few seconds and presses **Cancel**. The server's terminal reports how far the task got before stopping. The Inspector signalled the cancellation by closing the SSE response stream of that one request, which is what modern Streamable HTTP does in place of sending `notifications/cancelled`.

Next she starts the subscriptions server:

```bash
node test-servers/build/server-composable.js --config test-servers/configs/subscriptions-modern-http.json
```

She looks in the **Tools** tab for `update_resource`, a tool that the legacy counterpart of this config offers, and finds that it is absent. The modern config omits it on purpose. A stateless modern handler constructed per request holds nothing between calls, so the update would be applied to a disposable server instance and the following read would not see it.

She notes the same limit for her own test server. As long as it builds a stateless handler for each request, a mutation made in one call will be invisible to the read that comes after it.